Whether your code uses the Anthropic SDK decides how Claude API spans get attached to a trace you already record with OpenTelemetry. If it does, place the call inside one of your spans. If requests leave over raw HTTP or some other client, inject the trace context of the active span into the headers. Both routes in Python, where `tracer` is your tracer, `client` an `Anthropic()` client and `headers` your request header dict:

```python
# With the SDK: call from inside your span
with tracer.start_as_current_span("summarize_issues"):
    client.messages.create(
        model="claude-opus-5-6",
        max_tokens=1024,
        messages=[{"role": "user", "content": "Hello, Claude"}],
    )

# Without the SDK: inject trace context
TraceContextTextMapPropagator().inject(headers)
```